A front-end developer on a Team plan works inside his editor all day and wants to see what is using up his plan without opening a terminal. The Claude Code VS Code extension covers most of this in its Account & usage dialog. There he finds the attribution shares, which divide recent usage among skills, subagents, plugins, and MCP servers, along with the recommendations for changes. A Day and Week toggle switches the period.

One part is missing from the dialog: the Loops rows, which list heavy `/loop` and other session-scoped scheduled tasks. To see those, he runs `/usage` at the Claude Code prompt in v2.1.242 or later. The plan breakdown applies to Pro, Max, Ultra, Team, and Enterprise plans.